An engineering lead has a rough idea for a feature and ten minutes between meetings. He'd like to know whether the privacy policy covers it, but he expects a long questionnaire and nearly doesn't ask.

The policy-monitor skill of the privacy-legal plugin (GitHub repository anthropics/claude-for-legal) is written to avoid that. Its direct query mode starts when the user passes a description of a proposed practice to `/privacy-legal:policy-monitor`. If the description is vague, the skill tells Claude to ask one clarifying question before proceeding. The instruction continues: "Don't run a long intake — this mode should be fast."

He types his description in quotes after the command and answers the single question if one comes. The skill then compares the practice with the current policy and reports what is covered, missing or conflicting, as a draft for attorney review.